**Trace table: what happens to each Git request?**

Consider a self-hosted Claude Managed Agents server whose settings file contains this block, with every other Git setting at its default:

```yaml
git:
  allowed_hostnames:
    - code.example.com
    - vault-git.example.com:8443
  private_hostnames:
    - vault-git.example.com
```

| Situation | Result | Reason |
| --- | --- | --- |
| `https://code.example.com/team/app` | Host allowed | An entry without a port allows port 443. |
| `https://eu.code.example.com/team/app` | `400` | Git hostnames match exactly, with no wildcards or subdomains. |
| `https://vault-git.example.com:8443/team/app`, at a private address | Host allowed | The entry names port 8443, and the host is also in `git.private_hostnames`. |
| `code.example.com` resolves only to a private address | No connection | For hostnames outside `git.private_hostnames`, the server connects only to public addresses. |
| `https://code.example.com/group/subgroup/app` | Unusable | A URL has one owner and one repository name, so GitLab subgroups don't fit. |
| A session reaches 8 GiB of Git traffic on one server | `403` on its next Git requests | It hit `git.max_session_transfer_bytes`. |

A few details sit behind the rows. The `400` for an unlisted host says that the URL must be on `github.com`, even though this configuration lists other hosts. `git.private_hostnames` is a file-only setting, and its entries are hostnames from `git.allowed_hostnames` written without a port, which is why `:8443` appears only once above. The traffic count behind the `403` returns to zero whenever a sandbox picks up the session.

The exact-match rule in the second row doesn't carry over to the web tools. In `web_tools.allowed_domains`, the allowlist for `web_search` and `web_fetch`, an entry such as `example.com` does cover its subdomains.